`determination` and `confidence` are two required enum fields in the supplier-caused flag contract of Anthropic's claude-for-manufacturing plugin, the payload that passes a finding about a supplier's role in a defect to sourcing. `determination` takes one of `supplier_caused`, `supplier_contributing` or `not_supplier_caused`. `confidence` takes `high`, `medium` or `low`. The contract's worked example fills them in this way:

```yaml
determination: supplier_caused
confidence: medium
```